**`--no-chrome` in the Claude Code CLI**

`--no-chrome` is a Claude Code command-line flag that disables Chrome browser integration. Its scope is the session that it is passed to, so it is given on the command that starts the session. The flag needs no value after it:

```bash
claude --no-chrome
```

A session launched with this command runs with the integration between Claude Code and the Chrome browser turned off.